AfterShip Channels for TikTok Shop, a plugin for Claude, includes three status and plan tools: `check-billing-plan`, `check-onboarding-status` and `check-affiliate-plan`. It also includes three affiliate tools, named `enable-affiliate-store`, `get-affiliate-skill` and `get-affiliate-listings`. All six appear among the 24 tools in the plugin's listing in the Claude marketplace.